Oskar published his team's React component library to claude.ai last week. Now three other engineers will be changing components, and he wants everyone's updates to land in the one published copy. His plan was to paste the link in chat and hope people remember it.

Claude Code's `/design-sync` command, which publishes a React design system as a Design System artifact, already stores that link. Claude records it in this file:

```text
.design-sync/artifact.json
```

Oskar should commit the file, so that later syncs by him or his teammates update the same artifact. The file alone does not grant permission to publish. On Team and Enterprise plans, he also makes each teammate an editor of the artifact, which lets their syncs publish to it.